**Prerequisites of the Modal demo**

The Modal demo in the `anthropics/claude-quickstarts` repository, which runs managed-agent sessions in Modal Sandboxes, has a short list of requirements. It needs Python 3.12, the `ant` CLI at version 2.0 or later, and `jq`. Modal itself is prepared with `pip install modal` and `modal setup`. For Anthropic authentication there are two options: run `ant auth login` once, or export `ANTHROPIC_API_KEY` in the shell.